A warehouse inventory bot on Claude Sonnet 5.5 turns reasoning off with the setting below, yet the Claude API keeps returning 400s as the developer experiments.

```
thinking: {type: "between_tools"}
```

This mode switches thinking off on Claude Sonnet 5.5 and comes with its own limits. It returns a 400 when `output_config.effort` is `xhigh` or `max`, so the developer uses `high` or below, or enables thinking. It fails when `display`, `budget_tokens` or `block_binding` is sent beside it. A per-message effort change fails too, with an error such as `messages.N: output_config.effort 'low' differs from the 'high' in effect before it; ...`.

The setting also belongs to Claude Sonnet 5.5 alone. If the bot routes a request to any other model, the reply is a 400 reading `"thinking.type.between_tools" is not supported for this model.`